**Thesis pillar, risk entry and company description compared**

The initiating-coverage skill in Anthropic's anthropics/financial-services repository includes a template for equity research initiation reports. Three kinds of prose in that template differ in length, number and content.

| | Thesis pillar | Risk entry | Company Description |
|---|---|---|---|
| Location | Investment Thesis, pages 3-5 | Investment Risks, pages 3-5 | Start of "Company 101", pages 8-19 |
| Length | Opening sentence plus three paragraphs | 2-3 sentences | One page, with 3-4 paragraphs |
| Number | Three laid out, with 2-3 more as needed | 3-5 company-specific and 2-4 industry/market | One |

A pillar is a titled argument for the thesis, such as "Large and Growing TAM" (TAM is total addressable market), "Differentiated Technology/Product" or "Strong Execution and Management". It leads with a key statistic. Its first paragraph quantifies the market opportunity through current market size, growth drivers and the company's positioning. The second argues why the company will capture share, drawing on competitive advantages, go-to-market strategy and early traction or proof points. The third gives the financial impact as revenue opportunity, margin profile and timeline.

Risk entries are much shorter. Customer Concentration and Execution Risk on Product Roadmap are the example titles for company-specific risks, while Regulatory Uncertainty and Intense Competition illustrate industry or market risks. The format shown for the first company risk asks for a description, quantification if possible and mitigating factors.

The Company Description explains the business. It covers what the company does in plain English, how it earns money, its customers, its geographic presence and its scale or size metrics, and it adds a business model diagram showing how value is created.